**Two teammates, two different answers**

On Tuesday, a manager at a homework-help app answered Anthropic about some flagged messages by delivering a response file that said `no_violation`. On Wednesday, a developer's tool sent `violation` over HTTP for the same case and received a 400 error.

Anthropic counts the first response to a Safety Case, whether it arrives through the Safety Cases API (beta) or as a file. Tuesday's file closed the case. Any other valid response to a closed case returns a 400 error with `error.details.error_code` set to `case_closed`, which is what the tool saw.

An identical repeat behaves differently: sending the same response again returns 200 and changes nothing, so retries are safe. The developer makes the tool treat `case_closed` as "already answered differently" and stop, and the team agrees on a single person who submits each response.